`computer_toolset_20260801`, Claude's computer use toolset, adds about 4,500 input tokens to a request when declared with its default members. The figure is about 4,590 on Claude Sonnet 5 and about 4,520 on the other supported models, and it covers the member tool definitions and the tool use system prompt. Turning off `zoom` through `configs` removes about 410 tokens:

```json
{
  "type": "computer_toolset_20260801",
  "configs": {
    "zoom": { "enabled": false }
  }
}
```